**Q: I've been integrating telephony systems for years but can't find where Zoom Phone keeps number porting orders and SIP trunk data. Which tag?**

Look under the Settings tag. The Zoom Phone API inventory in the partner-built Zoom plugin for Claude places four GET operations for porting and SIP data there:

```
GET /phone/ported_numbers/orders             listPortedNumbers
GET /phone/ported_numbers/orders/{orderId}   getPortedNumbersDetails
GET /phone/sip_groups                        listSipGroups
GET /phone/sip_trunk/trunks                  listBYOCSIPTrunk
```

`listPortedNumbers` lists ported numbers, and `getPortedNumbersDetails` gets ported numbers details for a given `orderId`. On the SIP side, `listSipGroups` lists SIP groups and `listBYOCSIPTrunk` lists BYOC SIP trunks. These four make up half of the tag's eight operations; the other four read and update phone account settings and account policies.